**The compaction trade-off**

Compaction, which summarizes a long conversation so that an agent on the Claude API can continue from the summary, involves one central trade-off: choosing what the summary must retain and what it can safely drop. The risk lies in compacting too aggressively. Context that is subtle but critical can be lost, and its importance may become apparent only later in the task.